A museum's audio-guide prototype calls Claude directly, but the museum has not decided whether production will run through its AWS, Google Cloud, or Microsoft account. The developer wants a Sonnet model that will not force the decision.

Claude Sonnet 5.5 fits, because its launch on September 28, 2026 covered five platforms:

- the Claude API
- Claude in Amazon Bedrock
- Claude Platform on AWS
- Claude Models on Google Cloud (Google managed)
- Claude in Microsoft Foundry

Its model ID is `claude-sonnet-5-5`. The developer can build and tune the prototype against Claude Sonnet 5.5 on the Claude API and keep the same model whichever provider the museum picks. If the prototype was written for Claude Sonnet 5, it needs testing first: such code could break on Claude Sonnet 5.5, for example where it forces tool use.